# How to configure Claude Code web fetching and surveys on Bedrock, Agent Platform or Foundry

Two Claude Code behaviors need attention on Amazon Bedrock, Google Cloud's Agent Platform and Microsoft Foundry: the check that precedes a WebFetch request, and the rate of the session quality survey.

**Step 1: decide on the WebFetch domain safety check.** Before fetching, Claude Code by default sends each requested hostname to `api.anthropic.com`. If the deployment has restrictive egress that blocks traffic to Anthropic, set `skipWebFetchPreflight` to `true` to skip the check.

**Step 2: restrict domains yourself if needed.** Without the check, WebFetch tries any URL and does not consult the blocklist. Add `WebFetch` permission rules when you need to limit the domains it can fetch.

**Step 3: pick a survey rate.** These three platforms don't receive remote configuration, so an unset `feedbackSurveyRate` means the built-in rate of `0.005`. Elsewhere, an unset key means the rate that Anthropic sets remotely. The key is a probability between `0` and `1` that the survey appears when a session is eligible, and `0` keeps it from appearing. The VS Code extension's survey uses the same rate.

**Step 4: write the settings.** Both keys are valid in any settings file, whether user, project, local or managed.

```json
{
  "skipWebFetchPreflight": true,
  "feedbackSurveyRate": 0.05
}
```

For a single session, `CLAUDE_CODE_DISABLE_FEEDBACK_SURVEY` set to `1` turns the survey off regardless of the configured rate.